**Q: I assumed Claude could only tell me what to click or write a script for me. Is there a mode where it does the clicking itself?**

Yes. Computer use is the feature that lets Claude interact directly with a desktop environment and control a computer the way a human would. That changes Claude's role in a task. Without it, Claude describes the steps or generates code, and you carry out the work. With computer use, Claude performs the task itself: it looks at the screen through screenshots, then clicks and types in the applications it finds there. This opens up automation, testing and complex workflows that go beyond text generation. Run it in an isolated environment, never directly on your main system.